**Q: We have one shared toolset of about a dozen tools for all our Claude features. Fine to attach the whole set to a non-promptable podcast show-notes writer?**

Trim it. A non-promptable offering on Claude Platform should connect Claude to only the tools and data its task needs, and this is part of protecting against hidden instructions. Your show-notes writer reads transcripts, and transcripts, like files and web pages, can carry instructions that you didn't write. Go through the dozen tools and the data sources, keep those that writing show notes requires, and leave the rest disconnected for this feature. Pair that with Anthropic's guidance on indirect prompt injection, which is the other half of the same guardrail.